After an acquisition, one engineer looks after two products in two Claude API organizations: a meal-planning app and a property-listing writer. Claude Opus 5.6 answers for the first and is refused for the second, with nearly identical code.

The difference is data retention. Claude Opus 5.6 is a Covered Model, one that requires 30-day retention unless the organization qualifies to use it with zero data retention. The meal-planning organization has standard data retention, which already meets the requirement, so nothing needs changing there.

The listing writer's organization has a legacy zero data retention (Legacy ZDR) arrangement. It can meet the requirement by enabling 30-day retention for a workspace on the Claude Console's Data retention page and sending the requests from that workspace. The setting covers that workspace's requests to every model, and the organization's other workspaces keep Legacy ZDR.